An on-call operations engineer is tired of digging through logs during outages and of repairing cluster problems by hand. He asks what internal tooling other companies have made for this.

Money Forward, a Japanese cloud-based financial software company, built two such tools with Claude Code, according to Anthropic's case study.

The first is Sherlock, made for incident response. It helps investigate incidents by searching logs and surfacing past cases. The second is Lumos, an AI agent that automatically fixes Kubernetes issues and submits a PR, or pull request, within five minutes.

The two cover different parts of his job. Sherlock assists with the investigation of an incident, while Lumos makes a Kubernetes fix and submits it as a pull request. Both are internal tools that Money Forward's team built for its own use.